**MakeBox for GoHighLevel: How the Plugin Is Put Together**

MakeBox for GoHighLevel is a plugin in the Claude marketplace that links Claude to GoHighLevel, a CRM (customer relationship management system). According to its listing, users can work with contacts, conversations, SMS, appointments, pipelines and supported workflows, and the work runs through MakeBox MCP.

The link itself comes from a connector named Makebox Ghl, which connects to `mcp.makebox.ai`. Around that connector the plugin bundles skills, each covering one part of the job.

The skill `makebox-ghl` handles the groundwork. It sets up and uses the MakeBox GoHighLevel MCP connection. Before any live tools are used, it identifies three things: the selected location, the subscription, and the CRM task that is relevant.

A second skill, `makebox-ghl-api`, deals with tool selection. It looks up a GoHighLevel capability in the MakeBox MCP catalog and picks a registered tool, together with that tool's current schema and restrictions.

One more component, `makebox-crm-operator`, draws on the other pieces. Its listed purpose is to investigate or operate a GoHighLevel location, on the condition that the location is authorized. It does this with MakeBox MCP and whichever of the plugin's bundled skills are relevant.

Each of these parts answers a different question. Makebox Ghl determines where Claude connects, `makebox-ghl` establishes the location, subscription and task, `makebox-ghl-api` determines which registered tool to use, and `makebox-crm-operator` carries out the investigation or operation.